Agents, environments, vaults, and skills from Claude Managed Agents can be described in code alongside organization resources like federation rules, Workload Identity Federation issuers, service accounts, and workspaces. One tool has covered both groups since December 3, 2026, when infrastructure-as-code management came to Claude Platform in beta. That tool is the Terraform provider, and its source address in the Terraform Registry is `anthropics/anthropic`.